**How to match Claude apps gateway options to your proxy layout**

Two consecutive Claude Code releases changed what an operator of a Claude apps gateway can configure. Work through the three checks below.

**1. Is a forward proxy the gateway's only egress?** Egress means the route that outbound traffic takes. If every request has to leave through a forward proxy, use the variable added in Claude Code 2.1.277 (September 18, 2026):

```bash
CLAUDE_GATEWAY_PROXY_IS_EGRESS_BOUNDARY=1
```

With it set, each outbound request passes the hostname to the proxy instead of resolving it locally.

**2. Do you run your own proxy in front of a provider?** Version 2.1.277 also gave gateway upstreams an optional `headers:` map. Put static headers in it and the gateway sends them to that proxy. An upstream that needs no extra headers can omit the map.

**3. Which auto mode classifier should gateway sessions use?** Claude Code 2.1.278 (September 19, 2026) switched the auto mode default on gateways to the server-side classifier, which carries no charge for classifier overhead. The change equally covered Bedrock, Vertex and Foundry, as well as Claude API and Enterprise users. When a session falls back to a billed classifier, Claude Code warns about it. To opt out of the server-side default, 2.1.278 provided this setting for Bedrock, Vertex, Foundry and gateways:

```bash
CLAUDE_CODE_AUTO_MODE_SERVER=0
```

The two variables are easy to confuse in a configuration review. The one ending in `=1` concerns who resolves hostnames, and the one ending in `=0` turns off the server-side auto mode default.